**Do MCP tokens go in the settings file alongside `mcp.allowed_hostnames`? That's where I put the host for self-hosted Claude Managed Agents.**

They go in a vault. Vaults are the Claude Managed Agents feature for storing the credentials that Model Context Protocol (MCP) servers require, while the allowlist decides which hosts your server can connect to.

For an MCP server that uses OAuth, save its tokens as an `mcp_oauth` vault credential. A self-hosted server refuses that credential unless it has an encryption key or a secret manager; the Kubernetes and Docker Compose installs set the key. Also add the token endpoint's exact hostname to `mcp.allowed_hostnames`. Without that entry, the access token can't be refreshed, and the agent loses access once it expires.